Typing `/docs` at the front of a message, choosing "Output" followed by "Docs" in the message box, and simply asking Claude for a document mid-conversation all lead to the same result. A template-based route exists too: open the Artifacts tab, click "New" at the top right if the page has no templates on it, pick a Docs template in the gallery, and describe what should be written. Each of these creates a new doc in Claude Docs.